**Compliance API, no key sent: 404 on most endpoints, 401 on settings. Bug?**

No, that difference is expected. A Compliance API request with a missing key, or with a key that is neither a Compliance Access Key (`sk-ant-api01-...`) nor a Console Admin API key (`sk-ant-admin01-...`), normally gets a 404 with the bare message `Not found`. Two endpoints respond to the same requests with 401 `authentication_error`:

```text
GET /v1/compliance/organizations/{organization_id}/settings
GET /v1/compliance/organizations/{organization_id}/security_posture
```

The first is the organization settings endpoint and the second is the Security posture endpoint. If your client has one handler for missing or wrong-type keys, it should expect the 401 from these two paths and the bare 404 from the others.